**Q: I'm a bit nervous about file permissions. Will Anthropic's sandbox runtime overwrite the security settings on my folders on Windows?**

It won't replace them. Anthropic Sandbox Runtime (srt) enforces filesystem isolation on Windows (alpha) through NTFS discretionary ACLs (access control lists). The `srt-sandbox` account that runs sandboxed commands has no inherent rights on the calling user's files, so access has to be added. At `initialize()`, srt writes explicit ACEs (access control entries) that are additive and inheriting, and it never rewrites or replaces a path's existing security descriptor. These ACEs are written for the sandbox account. For `allowWrite` roots, they are written for the sandbox group and for an identifier that belongs to that root.